**Agent team token use in Claude Code**

Agent teams in Claude Code run several Claude instances, called teammates, and each one keeps a context window of its own. When teammates run in plan mode, a team uses approximately 7x more tokens than a standard session. Give the team tasks that are small and self-contained, because that limits how many tokens each teammate consumes.